**Sign in with your Console account** and **Create an API key** are the two routes that Claude Code v2.1.242 or later offers after you choose the Anthropic Console account at `/login`. Both sign you in to the Claude Console in the browser. The first, labeled `(recommended)`, keeps the OAuth token from that sign-in, stores it as an Anthropic profile, and creates no API key. The second, labeled `(legacy)`, creates a Console API key and stores it with your other credentials. If your organization turned off sign-ins without an API key, choose **Create an API key**.